Three months after giving teachers access to Claude, an assistant superintendent has to tell the school board whether staff are using it. His first attempt was a survey, and only a fraction of the teachers answered.

A better source is already available. The district set up a Claude for Teachers organization, the free Claude Enterprise organization for US K-12 schools and districts, and tracking usage is one of the standard Enterprise admin controls that come with it. Admins find it in Organization settings, the same place where they manage members, roles, connectors, and the default model. If the assistant superintendent isn't an admin himself, he can ask the district's Claude admin to review usage there and report back. The organization's members are school staff, since Claude for Teachers is for educators and student accounts aren't part of the offering.